Designation, certification, and exhaustion deadlines are the three kinds of upcoming leave deadline an attorney may need to see for a company's open employee leaves. When that question arises, or as a regular weekly routine, Anthropic's Employment Counsel plugin (`employment-legal`) offers a skill meant for exactly these two occasions. It is named `leave-tracker` and runs as `/employment-legal:leave-tracker`.